Carrying knowledge from one geospatial research project into later ones is possible by saving notes and reusable skills. MAIA, the research engine for questions about U.S. places, says in its Claude marketplace listing that it uses such saved notes and skills in subsequent projects. Users do the saving through the MAIA connector for Claude, whose tool list includes `save_skill`, `list_skills` and `save_to_maia_memory`.